Before Claude starts on a request that asks for JSON matching a schema, the Claude API may be busy compiling that schema, and the request can fail right there. An application using structured outputs should handle this by sending the request again at a later time. The errors that the API can return during this compilation of a JSON output schema are 429 and 529.